**`aws_credentials` and `gcp_access_token` entries run as the proxy itself**

On Claude Code's self-hosted Agent Proxy, an entry with `identity: aws_credentials` or `identity: gcp_access_token` makes sessions' calls run as the proxy's own AWS or Google Cloud identity. Through such an entry, a session could read the proxy's cloud secrets or obtain cloud credentials that work outside the proxy. For that reason, certain kinds of host, such as secret stores and identity services, must stay out of the entry's `allowed_hosts`, the list of hosts that the entry can be used with.